**When did Anthropic announce a way for company admins to restrict which Claude models their team can use?**

Anthropic announced it on July 1, 2026, in a Claude changelog entry titled "Enterprise admins can now control model access for their team." The feature is called model entitlements, and it was announced as a beta. It applies to Claude Enterprise plans and is aimed at IT staff and admins. With model entitlements, an Enterprise admin controls which models and which effort levels are available to users. The same announcement said admins can also set a default model that new conversations start with. The entry lists Enterprise as the account type and marks the feature with a Beta label.